An independent developer's Claude plugin loads fine on his machine with no README and no license, so he plans to submit it to Anthropic's directory as it is.

A plugin loads without those two things, but the directory requires both. The license can be supplied either way: set the `license` field in `.claude-plugin/plugin.json`, for example `"license": "MIT"`, or add a `LICENSE` file to the plugin folder. One of the two is enough.

The README must be at least 40 words long, not counting words inside code blocks. It should say what the plugin does, how to use it, and what data it sends, and the directory shows it as the listing's description.

At submission, the developer portal validates the manifest, README, license, and scripts. Writing with the plugin pre-submission checklist open helps validation pass the first time.